**Do I need to upgrade every agent in a multiagent setup?**

*Planning a migration here. We'd like to start sending `system.message` events in Claude Managed Agents, and a colleague says all our subagents must move to supported models first. That's a lot of retesting.*

Your colleague is mistaken. A `system.message` event, which appends system context mid-session, lands on the primary thread only. For that reason only the agent's primary model is checked, and subagent models aren't considered at all. A primary agent on Claude Opus 4.8 can receive the event even if a subagent runs Claude Sonnet 5, which doesn't support it. The reverse fails: with Claude Sonnet 5 as the primary model, the event is rejected with `model_does_not_support_mid_conversation_system`, whatever the subagents use.